Captions for a wildlife photo archive have to start with "Species:", and the cataloguer's script keeps receiving a friendly lead-in first. The script runs on Claude Opus 4.5, which is deprecated on Anthropic-operated platforms.

A prefill fixes how the reply opens. The developer writes the first words in an `assistant` message at the end of `messages`, and Claude continues from them, which sets a fixed format and skips the preamble. The Messages API accepts this only on Claude 4.5 and earlier models that aren't retired on the platform in use; other models return a 400 error.

```python
import anthropic

message = anthropic.Anthropic().messages.create(
    model="claude-opus-4-5-20251101",
    max_tokens=1024,
    messages=[
        {"role": "user", "content": "Caption this sighting: a red fox in snow."},
        {"role": "assistant", "content": "Species:"},
    ],
)
```

In this Python SDK call, the prefill ends at the colon because trailing whitespace causes a 400 error. The response holds only the continuation.